Mis-taps are more likely when controls are tiny or crowded, so a developer adapting an MCP App for Claude's mobile apps leaves sufficient room between interactive elements and picks generous buttons over small text links. The main action sits low on the screen, within natural thumb reach. For size, the figure to meet is 44 x 44pt, which is the minimum tap target and follows the Apple HIG and Material guidelines.